# Comparing DSAR Deadlines: CCPA, GDPR and Other US States

DSAR (data subject access request) response drafting is one of the workflows of the Privacy Counsel Plugin, the privacy-legal plugin in Anthropic's claude-for-legal repository. Its Privacy Currency Watch file, current as of May 2026, records these response timelines:

| Regime | Initial window | Extension |
|---|---|---|
| CCPA (California) | 45 days | 45 days, with notice |
| GDPR | 1 month | 2 months |
| Other US states | Varies; verify the specific state's window | Not given in the file |

CCPA is measured in days and GDPR in months, and the extension equals the initial window only under CCPA. For the remaining states the watch list gives no figures, and it cautions that the plugin's defaults may be out of date for the newest ones.

The third row covers many jurisdictions. As of May 2026 the file counted 20 states with comprehensive privacy laws in force or imminent: California (CCPA/CPRA), Virginia, Colorado, Connecticut, Utah, Iowa, Indiana, Tennessee, Montana, Oregon, Texas, Florida, Delaware, New Hampshire, New Jersey, Kentucky, Maryland, Minnesota, Nebraska and Rhode Island. "The map grows every year," it says, and it sends readers to the IAPP state law tracker for current effective dates and the most recent additions.

A skill in the plugin that cites a privacy rule, effective date or threshold is supposed to attach a caution. The note says that privacy law is moving, that the point may have changed since training, and that it should be verified at a named source, and it refers the reader to `references/currency-watch.md`.